**I'm about to write my own JSON parsing for the body of `client.WithRawResponse.Messages.Create`, since "raw" presumably means I'm on my own. Correct?**

Skip the parser. `WithRawResponse` in the Anthropic C# SDK exposes the status code, headers and raw body, and a non-streaming raw response can still be turned into its C# class by awaiting `Deserialize()`:

```csharp
using System;
using Anthropic;
using Anthropic.Models.Messages;

AnthropicClient client = new();

MessageCreateParams parameters = new()
{
    MaxTokens = 1024,
    Messages = [new UserMessageParam { Content = "Explain async in one line" }],
    Model = Model.ClaudeOpus5_6,
};

var response = await client.WithRawResponse.Messages.Create(parameters);
Message deserialized = await response.Deserialize();
Console.WriteLine(deserialized);
```

The result is a `Message` from the `Anthropic.Models.Messages` namespace, the type that a plain `client.Messages.Create` call produces when awaited. This applies to non-streaming calls. A streaming raw response is deserialized with `Enumerate()` instead.